Access Transparency is available to eligible customers in two places: the Claude API and Claude Platform on AWS. The feature records an event when Anthropic personnel read a customer's retained Messages API or Claude Code content. It is obtained by request, and the customer's Anthropic account representative is the person who can set that request up.